**How to build a successful result for a browser use member call**

With the Claude API browser use tool (`browser_toolset_20260801`), your application executes member tools such as `screenshot`, `zoom`, and `switch_tab`, then returns a `tool_result` for each call. These steps keep a successful result valid; breaking any of them produces an `invalid_request_error`.

1. **Label the result.** Set `"toolset_name": "browser"` exactly. Apply the label only when the call was a browser member call, and leave it off results for your other tools.

2. **Branch on tab management.** For `new_tab`, `switch_tab`, `close_tab`, and `list_tabs`, make `content` a single `browser_state` block (the structured report of open tabs and changes) with no text beside it. The API builds what Claude sees from that block. A `new_tab` result additionally carries exactly one `tab_opened` state change, and it must identify the active tab.

3. **Use only the permitted block types.** Member results can contain `text`, `image`, and `browser_state`. Nothing else is accepted.

4. **Resize images first.** The API doesn't downscale toolset images. An `image` over your model's image size limits is rejected, and a stricter per-image limit applies once the request holds more than 20 images. Screenshots and `zoom` images in earlier results count toward that number.

5. **Omit what is empty.** If there is no event to report, leave out `state_changes`, or on members where the block is optional leave out `browser_state` entirely. An empty `state_changes` array is an error.

A click that changed nothing about the tabs can be this small:

```json
{
  "type": "tool_result",
  "tool_use_id": "toolu_01EgTXj1FjE2FCTt2zNFWLao",
  "toolset_name": "browser",
  "content": [{ "type": "text", "text": "Clicked element ref_5." }]
}
```